**`list_cost` doesn't exist on my Go object**

*Porting Managed Agents code to the Go SDK. `list_cost` isn't there. Removed?*

It's still there, written `ListCost`. The usage fields of Claude Managed Agents (beta) follow different casing depending on the SDK language:

| Field in JSON | Java, PHP | C#, Go |
| --- | --- | --- |
| `list_cost` | `listCost` | `ListCost` |
| `active_seconds` | `activeSeconds` | `ActiveSeconds` |

C# and Go capitalize the enclosing objects as well: `usage` becomes `Usage`, and `budget` becomes `Budget`. In Go, then, look for `ListCost` and `ActiveSeconds` on the `Usage` of a session or a thread. `ListCost` holds consumption priced at public list rates, and `ActiveSeconds` holds active running time.